Weekly emails from a fitness chain's tooling team sort Claude plugins into "blocked" and "minor notes," and every warning goes under "minor notes."

That sorting hides something. In the Claude Enterprise Plugins API, `content_scan.assessment` is the scan's verdict on the served version, and `warn` has two meanings: something found that does not block use, or a failed scan that was allowed in claude.ai. A warned plugin may therefore have failed its scan.

The other values are `fail` (something found that blocks use), `pass` (nothing found), and `unknown` (no verdict). `assessment` is set only when `content_scan.status` is `completed` and is `null` otherwise, so `null` should not be counted as a pass.

The email should put `warn`, `fail`, and `unknown` up for review. Leaving `warn` out makes sense only if the team accepts every failed scan allowed in claude.ai.